For a parking app's maintenance agent, slow test runs already get a quick "still working" reply. Its author has now sketched a `finished: true` field for the moment the outcome arrives and wants to know where it goes.

It goes nowhere. With async tools on the Claude Messages API, where a slow custom tool call is answered at once and completed later, every `tool_result` block ends its call unless it carries `status: "running"`. The block that ends the call, called the final result, needs no marker:

```json
{ "type": "tool_result", "tool_use_id": "toolu_01", "content": "227 passed, 1 failed: test_login" }
```

The rule also works against a careless acknowledgement. An early reply that omits `status: "running"` is a final result and closes the call, whatever its text says. Running and late results need Claude Opus 4.8 or a newer model; older models return a 400 error.